**I'm writing a logger for Messages API responses. When the advisor gets consulted, how do I link the call to its answer?**

Match on the ID. A successful call to the beta advisor tool puts two blocks into the assistant's `content`, in this order: a `server_tool_use` block named `"advisor"`, then an `advisor_tool_result` block. The second block's `tool_use_id` repeats the first block's `id`, and its `content` holds the advice. With a Claude Opus 4.8 advisor, which returns plaintext, the pair looks like this:

```json
[
  {
    "type": "server_tool_use",
    "id": "srvtoolu_abc123",
    "name": "advisor",
    "input": {}
  },
  {
    "type": "advisor_tool_result",
    "tool_use_id": "srvtoolu_abc123",
    "content": {
      "type": "advisor_result",
      "text": "Use a channel-based coordination pattern..."
    }
  }
]
```

The executor's own `text` blocks can appear before and after them.